Dolly, the education company that uses Claude in Amazon Bedrock to help UK teachers, was founded by former teachers. The members of its founding team had left the classroom for software engineering roles because of the frustrations of the job, chiefly its repetitive administrative burden, so they knew the problem firsthand. Owen Morgan is Dolly's co-founder and CTO (chief technology officer).